**Q: So if I define a security reviewer as a custom subagent in Claude Code, it gets used without my prompting, but I can still call it directly. Have I understood that?**

You have. Per Anthropic's April 2026 guide, once a custom subagent (a reusable specialist defined in a markdown file) exists, Claude delegates to it automatically whenever a task matches its description, with no prompting required. It can also be invoked by name:

```
Have the security-reviewer look at the staged changes.
```

Because the description field drives delegation, the guide advises stating trigger conditions: "Reviews code for security issues before commits" routes better than "security expert."